The first plan for a grocery chain's inventory assistant looked simple. The stock data is served by a Model Context Protocol (MCP) server in the chain's data center, and the developer proposed adding Anthropic's IP addresses to the firewall allowlist so Claude could call it. The infrastructure team declined, because that network segment accepts no inbound traffic from outside parties.

MCP tunnels fit when you can't allow inbound traffic from Anthropic's IP addresses. A tunnel gives Claude a path to a private MCP server, and its connections begin inside your network, so no inbound firewall rules are required and the allowlist request can be dropped.

The developer is writing the assistant with the Messages API, which puts it on Claude Platform. MCP tunnels are in research preview on Claude Platform and require an access request before a tunnel can be set up.